**Q: Custom skill for Claude is eating tokens. What's the fix?**

Use lazy loading, which the Claude Cookbook lists as its strategy for reducing a custom skill's token usage. The idea is that the skill's files are referenced only when they are needed, not all of them for every request.

Take a brand guidelines skill whose folder holds SKILL.md, a `REFERENCE.md` with additional documentation, and an `assets/` directory of logos and templates. With lazy loading, `REFERENCE.md` is brought in only for tasks that call for that extra detail. It also helps to keep SKILL.md itself under the Cookbook's recommended 5,000 tokens, and to monitor token usage and performance as you tune the skill.